Firecrawl already used Claude in several ways before it adopted Claude Tag, Anthropic's agent for team channels. Engineers worked in Claude Code, teammates ran their own Claude chats, and in January the company built a Claude-powered bot for its support system. Most of that work happened in sessions only one person could see. "Someone could investigate a problem with AI, but the rest of the team saw only the answer or the pull request they chose to share," said cofounder and Chief Growth Officer Eric Ciarla. Anthropic's case study adds that whoever picked up the work next had to rebuild the background, assumptions and failed attempts.